Midway through a chat, users of a home-renovation planner can flip a toggle from imperial to metric units. The C# code currently handles this by rebuilding the top-level system prompt string before the next Claude API call.

The Anthropic C# SDK supports mid-conversation system messages for this case. Add a `SystemMessageParam` to the `Messages` list and leave `System` exactly as it was. The entry goes right after a user message, either last in the list or followed by an assistant turn. Code on the beta path uses `BetaSystemMessageParam` instead.

```csharp
// client is an AnthropicClient; messages is the List<MessageParam> history
messages.Add(new UserMessageParam { Content = "How much tile do I need for the hallway?" });
messages.Add(new SystemMessageParam { Content = "From now on, use metric units." });

var reply = await client.Messages.Create(new MessageCreateParams
{
    Model = "claude-opus-5-6",
    MaxTokens = 1024,
    System = "You are a renovation planner.",
    Messages = messages,
});
```